An operator who hands over a tenant ID along with an agent ID changes one segment of the identifier that a Keycloak administrator builds for a self-hosted Claude Managed Agents agent. With `TENANT_ID` and `AGENT_ID` as placeholders and `https://deploy.example.com` as a sample issuer URL of the deployment, the result is:

```
wimse://deploy.example.com/issuers/TENANT_ID/agent/AGENT_ID
```

Without a tenant ID, that segment reads `default`. Either way, the `https` scheme turns into `wimse` and the agent ID comes last. This string is the `sub` of the agent's workload authorization grants.